Fast mode on the Claude API brings two separate kinds of limit. A request uses fast mode when it includes this setting:

```json
{
  "speed": "fast"
}
```

Its rate limits are separate from standard rate limits and apply to every model with fast mode. Exceeding one returns a 429 error with a `retry-after` header. Its ramp limits, which cap how fast token usage can grow, are separate from the ramp limits for standard-speed usage of the same model.